Placeholders replace some details in the Compliance API Activity Feed when an account-level activity, one that belongs to a member's account, was recorded for a member on a domain that the parent organization has not verified. The `ip_address` reads `0.0.0.0` and the `user_agent` reads `UNKNOWN`. On `claude_user_settings_updated`, every `previous_value` and `current_value` is `null`. Most of these details are restored once the domain is verified.